# Task notifications and their subkinds in the TypeScript Agent SDK

In the TypeScript Agent SDK, a user-role message can carry an `origin` that records its provenance. The kind `task-notification` marks a delivery that arrives without a fresh user prompt, and its optional `subkind` field says what raised it. The field requires Claude Code v2.1.213 or later.

Claude Code sets `subkind` in two situations. One is when Anthropic servers verified where the notification came from. The other is when your application declares the message as a scheduled run, which needs TypeScript Agent SDK v0.3.280 or later. The values include these three:

- **`scheduled-trigger`** marks a cloud scheduled task's stored prompt, delivered because its schedule, API trigger, GitHub trigger or **Run now** fired. A prompt that your application declares as a scheduled run has the same value. Claude Code presents these to the model as the session's assigned task, with a notice that differs from the one on other task notifications.
- **`peer-send-message`** (Claude Code v2.1.224 or later) marks a message that another of your sessions sent with `send_message`, the server-side tool that cloud sessions use to message each other. The servers must have verified that both sessions belong to the same private group of sessions. Without that verification, the delivery has no subkind.
- **`external-event`** (Claude Code v2.1.330 or later) marks a report of an event outside the session, and the report can quote a third party. PR activity can arrive with this value or with no `subkind`.

Background events, such as a finished task, are task notifications that have no `subkind`. Messages from the cross-session `SendMessage` tool fall outside this category: they aren't task notifications, and they carry `kind: "peer"` along with the peer origin fields.